**Q: Cache hits fell off after we started using thinking on the Claude API. Could the two be connected, and where would I even look?**

They could be. The prompt cache can be invalidated when thinking is in use, so the connection is worth investigating. What invalidates the cache is documented together with thinking's context rules, in the same reference that explains which earlier thinking blocks each model keeps and how thinking counts against the context window.

If your requests use extended thinking, there's a second place to check, since extended thinking has caching rules of its own in its own reference. Compare your request pattern with whichever rules apply. When you estimate what the lost hits cost, use your model's pricing, because the price of a cache read differs by model.